Version 2.1.280 of Claude Code is the release named as the one this display has been run on, and `claude plugin test .` is the command that runs its tests on the engine's own test kit. Its hooks target "a feature that may change between releases", in the words of the plugin's hooks README. These details describe the live progress pane of the code-modernization plugin.